Support for internet-hosted Model Context Protocol (MCP) servers, known as remote MCP servers, is found in many MCP clients and is not exclusive to Claude. What a person learns about connecting to such a server in Claude carries over broadly to other applications that are MCP-compatible. In Claude specifically, the feature that makes the connection is named Custom Connectors.